**Busy, archived, and replying sessions in Claude Desktop**

A Code tab session in Claude Desktop that is in the middle of a task reads a message from another session only after its current work is done, since Claude Code holds it until then. An archived session can't receive one, and Claude lets you know of any failed delivery. Replies travel back to the sender. You can always identify the origin, because the message appears as a card with the sending session's title and a link back.